**CMEK setup through the Admin API on Claude Platform**

CMEK, short for customer-managed encryption key, is set up on Claude Platform with three Admin API calls made in a fixed order. The first call creates the external key, the second validates it, and the third attaches it to a workspace. This sequence applies to Claude Platform. Claude Enterprise, Claude Platform on AWS, and Claude Models on Google Cloud (Anthropic managed) each have their own CMEK setup steps, and organizations on those offerings follow those steps instead.